Omar has two add-ons loaded in Claude Code: a colleague's panel and his own. His drawing code answers for every panel, and he wants it to stay out of his colleague's.

The cause lies in how a Claude Code mod's `ui.render` hook works. With the filter `{ component: 'Pane' }`, the hook runs each time Claude Code draws a pane, including panes that other mods opened. The fix is to compare `e.requestId` with the `id` his mod passed to `$.ui.open`, and hand everything else along:

```javascript
const PANE = 'hello-tabs'

export function register(on) {
  on('ui.render', { component: 'Pane' }, async ($, e, next) => {
    if (e.requestId !== PANE) return next(e)
    const { Text } = $.ui.resolve(e)
    return Text({ children: ['This is the first tab.'] })
  })
}
```

Returning `next(e)` leaves other mods' panes alone, so Omar's content appears only in the pane he opened as `hello-tabs`.